A key ARN is the identifier to supply when an Amazon S3 bucket's default encryption is pointed at a new KMS key for Enterprise Frontier Safeguards (beta). This step is part of changing keys on customer-owned storage whose IAM roles you created with your own tooling. The new key also has to satisfy the requirements that apply to the bucket's key when you create the bucket and its KMS key with your own tooling.